**Q: I've built a few Zoom integrations and assumed the Claude Zoom plugin ships the Whiteboard MCP server alongside the main one. Is that what the changelog says?**

No, the changelog says the opposite about Whiteboard. For the partner-built Zoom plugin in anthropics/knowledge-work-plugins, a Claude plugin for planning, building and debugging Zoom integrations, the "Unreleased" entries record two changes to its MCP servers. The main Zoom MCP server configuration was bundled in `.mcp.json`, the file that defines the plugin's Zoom connectors. The Whiteboard MCP server was removed from the bundled plugin surface. The plugin's README installation steps do still show an export line for a Whiteboard token:

```bash
export ZOOM_WHITEBOARD_MCP_ACCESS_TOKEN="your_zoom_user_oauth_access_token"
```

The changelog nonetheless lists the Whiteboard server as removed.